`.run()` and `.handle_item()` on `EnvironmentWorker`, the Anthropic SDK worker for Claude Managed Agents self-hosted environments, differ in whether they claim work. `.run()` is the always-on loop and claims items from Anthropic's work queue, while `.handle_item()` only services an item that is already claimed. The class has no `run_one()` method. Apart from `.run()`, claiming is done by the mid-level poller.